A podcast production tool uses Claude through Amazon Bedrock to write show notes for the radio networks that subscribe to it. One network asks whether the prompts and responses that get retained could sit in storage that it controls. The tool's developer isn't sure which setup applies, since her company is the one calling Bedrock while the network only uses her product.

The feature is Enterprise Frontier Safeguards (EFS), which keeps retained prompts and responses in customer-controlled storage. In EFS terms her company is a "platform": a business that serves Claude through Amazon Bedrock to customers of its own. The radio networks are its "end customers". She should therefore follow the path for becoming an EFS platform on Bedrock and then onboard the network. She also has to confirm that the Claude model behind her tool is one that EFS covers, because the platform setup applies only to those models.